**`workspace_ids[]` and destination state**

The `workspace_ids[]` filter on the Claude API's List Telemetry Destinations endpoint (`GET /v1/organizations/telemetry_destinations`) selects by workspace coverage and ignores state. Destinations in either state can match, so a filtered result is not limited to enabled ones. To tell which returned destinations are enabled, read each destination's `state` field, which has this value on an enabled destination:

```json
{
  "state": {
    "type": "enabled"
  }
}
```